Once Claude Tag, Claude working in a team's Slack, is enabled for an organization, one-to-one direct messages (DMs) with it work only when four conditions all hold:

1. `Allow direct messages` is on, on the Claude Tag page.
2. The person has connected a Claude account or, in a workspace where Claude Tag is on, is a full workspace member (not a Slack guest) still within the limited time the organization pays for.
3. `Who can tag Claude`, which applies to DMs too, includes the person.
4. On Slack Enterprise Grid only, the person's home workspace is paired.